**My understanding is that after a `change_outcome_unknown` error from the Claude API, I can resend the identical request without duplicating whatever already went through. Is that so?**

That's right. The Organization error `change_outcome_unknown`, returned with HTTP status 503, means that some of the request's changes may have been saved and others not. The way to finish the job is to send the same request again, and changes that were already saved aren't repeated when you do. Until you resend, treat the operation as possibly incomplete, because the error doesn't establish that everything was saved or that nothing was.